**So D&B Risk Analytics for Claude has a single screening tool that also covers alerts, correct?**

That is mistaken. The Claude marketplace listing for Dun & Bradstreet's D&B Risk Analytics plugin shows four tools with "Screening" in the name: `RAScreeningEventsTool`, `RAScreeningMatchesTool`, `RAScreeningSubjectsTool` and `RAScreeningAlertsTool`. Beyond those four, the plugin lists `RADnBAlertsTool` and `RANotificationsTool` as separate entries. That makes two tools with "Alerts" in the name, one inside the screening group and one outside it. Screening and alert triage are both among the risk workflows that Dun & Bradstreet says teams can execute with the plugin.